**Choosing an email address for API access**

When a person with a Claude plan (free, Pro, Max, Team, or Enterprise) wonders which email to use for Claude API access, the recommended answer is the address already attached to their Claude account. Both accounts are allowed to share it, and they continue to run independently. Anthropic offers this advice as a tip for the Claude Console sign-in, the Console account being the one that provides API access.